Code written to parse standard Claude API responses meets the same format when the request goes through Azure-native Foundry endpoints such as `https://{resource}.services.ai.azure.com/anthropic/v1/*`, where `{resource}` is your Foundry resource name. Claude in Microsoft Foundry keeps the standard Claude API response format, and that format includes the `usage` object.